Rewriting dependencies first and then running the migrated work on a live cluster is the two-pass approach Oracle describes for Databricks to Oracle AI Data Platform (AIDP) migrations. After the dependency rewrite of the first pass, the second pass works with Claude on a live AIDP cluster to execute, verify and fix cells one at a time. The plugin built on this design is Oracle AI Data Platform Workbench Databricks Migrator.